After twenty years of learning her field, a senior lab manager watches junior colleagues produce working programs in an afternoon with AI help. She wonders what her experience is worth now that code is so easy to get, and she would like an argument grounded in a real project.

The Code with Claude session "Claude can code, experts still matter: building BioKEA's biodiversity stack" takes up this question. It draws on a scientist-founder's work building BioKEA's full biodiversity discovery stack with Claude as primary coding partner, and it covers two things. One is the patterns that worked during that build. The other is the session's argument about expertise, given in its description as "why taste and domain judgment become the real leverage when generation is cheap." In the session's view, cheap generation moves the advantage to the taste and field knowledge that an expert brings.